Type casts litter the code of a coworking-space enquiry bot. Each time Claude returns a contact, the TypeScript developer asserts its shape by hand so that the compiler allows `contact.email`.

The TypeScript SDK can infer that shape. With structured outputs, Claude's response follows a JSON schema. When the schema given to `jsonSchemaOutputFormat()` is declared with `as const`, `response.parsed_output` from `client.messages.parse()` gets a matching type:

```typescript
import { jsonSchemaOutputFormat } from "@anthropic-ai/sdk/helpers/json-schema";

const format = jsonSchemaOutputFormat({
  type: "object",
  properties: {
    name: { type: "string" },
    email: { type: "string" },
    plan_interest: { type: "string" },
    demo_requested: { type: "boolean" }
  },
  required: ["name", "email", "plan_interest", "demo_requested"],
  additionalProperties: false
} as const);
```

Passed as `output_config: { format }`, this types `parsed_output` as `{ name: string; email: string; plan_interest: string; demo_requested: boolean } | null`. The union includes `null`, so the bot checks for it before reading a field. Inference has a limit: for an imported or generated schema, `parsed_output` is typed as `unknown`.